**Q: One of our self-hosted Claude Code sessions started fine, then hung. I assumed `--startup-timeout-min` would clean it up, but the slot was never freed. Is the timeout broken?**

No, the startup timeout simply stops applying at that point. Once the session's child process initializes, the Claude Code self-hosted runner clears the startup count, and `--release-idle-session-min` decides when the slot is released. That flag frees a slot after N minutes of inactivity once a turn finishes or the session is waiting on the user. It defaults to `0`, which disables it, and some sessions don't count as idle.

For a child that is alive but stuck, set `--kill-session-after-min` on the runner. These flags belong to self-hosted environments, a public beta on Team and Enterprise plans.